Devon maintains his company's launcher script on Linux and wants to try a new build with Claude Code without touching the deployed settings. He also noticed that background sessions kept using the old launcher after a change.

Claude Code's `processWrapper` setting (macOS and Linux, user or managed settings, v2.1.210 or later) places a launcher command before the background processes Claude Code starts. Its per-session override is the `CLAUDE_CODE_PROCESS_WRAPPER` variable, which takes precedence over the key. Devon can point the variable at the new build and leave the settings file alone.

The old launcher persisting is expected. Background sessions use whichever launcher the background service started with, so a service that began under the earlier one keeps applying it to them.